To generate a PDF report with a title and a table in Python, collect the pieces in order in a list and pass that list to a document builder. The heading is a `Paragraph` in the `'Title'` style of the sample stylesheet, and the table is a `Table` made from a list of rows. Anthropic's pdf skill in anthropics/skills shows this in its REFERENCE.md with reportlab's `reportlab.platypus` module, where the builder is `SimpleDocTemplate("report.pdf")` and the last call is `doc.build(elements)`.

```python
from reportlab.platypus import SimpleDocTemplate, Table, TableStyle, Paragraph
from reportlab.lib.styles import getSampleStyleSheet

data = [
    ['Product', 'Q1', 'Q2', 'Q3', 'Q4'],
    ['Widgets', '120', '135', '142', '158']
]
styles = getSampleStyleSheet()
elements = []
elements.append(Paragraph("Quarterly Sales Report", styles['Title']))
elements.append(Table(data))

doc = SimpleDocTemplate("report.pdf")
doc.build(elements)
```